**Q: We've had a Zoom Team Chat integration running for a while and now want to change which permissions it asks for. A colleague says the people already using it might have to approve the app again. Is she right?**

She is. The permissions an app requests are its scopes, and the partner-built Zoom plugin in Anthropic's knowledge-work-plugins repository covers this case in its Team Chat API token management example. One of the pitfalls listed there reads: "When you change scopes, existing users may need to reauthorize." The warning is about users who authorized the app before the scope change. Its wording is "may need", so it flags reauthorization as a possibility to plan for and does not say that every scope change forces it.